**The Honeycomb Plugin: What It Contains**

The Honeycomb plugin is listed in the Claude plugin marketplace on claude.com. It provides skills, agents and workflows for Honeycomb observability, and its listing names five areas of coverage: query patterns, production investigations, SLOs (service level objectives), OpenTelemetry instrumentation and Beeline migration. The plugin is designed to complement the Honeycomb MCP server.

Its contents fall into four kinds of component: skills, a command, agents and hooks.

*Skills.* Each skill addresses one topic in working with Honeycomb. Six are listed:

- beeline-migration
- create-honeycomb-board
- metrics-queries
- observability-fundamentals
- otel-genai-instrumentation
- otel-instrumentation

Two of the names begin with "otel", which is short for OpenTelemetry.

*Command.* The link between the plugin and the server it complements is handled by a slash command:

```
/honeycomb-setup
```

This command sets up the Honeycomb MCP server connection for Claude Code.

*Agents.* The plugin lists two agents, honeycomb-investigator and instrumentation-advisor. The first carries out investigations of production issues, and the second works on improving an application's observability.

*Hooks.* A hook runs at a fixed point relative to a tool call. The Honeycomb plugin includes two, whose names state their timing. PreToolUse runs before a tool call, and PostToolUse runs after a tool call.

Counted together, the marketplace listing for Honeycomb shows six skills, one command, two agents and two hooks.